**Create a Memory with curl (Amazon Bedrock, beta)**

Create a Memory, a beta Claude API endpoint on Amazon Bedrock, adds a text document to a memory store. The curl request below signs the call with AWS SigV4 through `--aws-sigv4`, passes the AWS access key ID and secret access key in `--user`, and sends the session token in the `x-amz-security-token` header.

```bash
curl https://bedrock.$AWS_REGION.amazonaws.com/anthropic/v1/memory_stores/$MEMORY_STORE_ID/memories \
    -H 'Content-Type: application/json' \
    -H 'anthropic-version: 2026-10-21' \
    -H 'anthropic-beta: managed-agents-2026-04-01' \
    --aws-sigv4 "aws:amz:$AWS_REGION:bedrock" \
    --user "$AWS_ACCESS_KEY_ID:$AWS_SECRET_ACCESS_KEY" \
    -H "x-amz-security-token: $AWS_SESSION_TOKEN" \
    -d '{
          "content": "content",
          "path": "/P"
        }'
```